**Agent versions after a model update**

An agent version in Claude Managed Agents (beta) is created when an agent is updated, including when its model changes. Three things stay on the old version after the update:

* version pins used when creating sessions
* scheduled deployments
* other agents that list this agent

Each has to be moved to the new version. Any further agent that gets updated during the migration also receives a new version, so the same check repeats for it.